**Q: Huge system prompt, Python SDK. Where does the cache setting go?**

It goes on a text block inside `system`. Pass `system` as a list of blocks and attach `cache_control` to the block holding your long text. The Claude Cookbook prompt caching tutorial (August 14, 2024) used this shape with `claude-sonnet-4-5`, putting a whole novel in `system_message`:

```python
import anthropic

client = anthropic.Anthropic()
response = client.messages.create(
    model="claude-sonnet-4-5",
    max_tokens=300,
    system=[
        {"type": "text", "text": system_message, "cache_control": {"type": "ephemeral"}},
    ],
    messages=messages,
)
```

Expect the first request to write the cache without much speedup. Later requests read the stored system prompt, which you can confirm through `usage.cache_read_input_tokens`.